**Self-hosted Managed Agents: is every memory file write uploaded instantly?**

No. `EnvironmentWorker`, the SDK worker (Python, TypeScript or Go) that runs tools in a self-hosted Claude Managed Agents sandbox, keeps a local working copy of each attached memory store and reconciles it after tool calls. It does so at most once per sync interval, which defaults to 15 seconds. A reconciliation moves data both ways: changes made to the store remotely are written to disk, and files that the agent changed are uploaded. You can change the interval through the worker option `memory_sync_interval` (Python, seconds), `memorySyncIntervalMs` (TypeScript, milliseconds) or `MemorySyncInterval` (Go, a duration), with a minimum of 5 seconds.